To find out when a Claude Tag routine in a Slack channel last ran, what schedule it follows, or what its status is, open the channel's Configure page on claude.ai. Sending `@Claude !configure` in the channel gets Claude to post a link to that page. Every routine belonging to the channel appears there with those three details, under the tab called **Scheduled tasks**.